**Q: We don't want to use Git, so we're hosting a marketplace file on a web server for Claude Desktop on 3P. Can the plugin zips live on a separate CDN domain?**

No, they have to share the manifest's origin. With an `allowedPluginMarketplaces` entry whose `source` is `url`, the hosted `marketplace.json` is the manifest, and it lists each plugin as an `archive`: a zip `url` plus that zip's `sha256`. Those archives must be on the same origin as the manifest.

```json
{ "source": "url", "url": "https://plugins.example.com/marketplace.json" }
```

For this entry, the zips are served from `https://plugins.example.com` too. Open that host on your firewall. If the entry sends a credential with its fetches, the credential goes only to that host.